**Our wiki resolves only over VPN, so Claude Desktop's built-in browser never sends its address to Anthropic. Correct?**

That depends on the name. On third-party (3P) deployments, the built-in browser (`builtinBrowserEnabled`, since version 2.2553.0) checks public site addresses, query removed, against Anthropic's site safety list. Private addresses, names resolving to them, and internal-suffix or single-label names are never sent. A name under a public domain, however, is checked even if only your VPN resolves it.

The check is signed out and carries no account, organization or device identifier. The exception is an Admin Console organization, where the check is signed in, on the host that serves the configuration.